Grant writers on a nonprofit's drafting platform got useful advice from Claude, then spent their afternoons copying each suggestion into the proposal by hand. The platform's developer wanted the changes to land in the documents themselves.

Claude Platform's text editor tool fits this case. With it, Claude works directly on files instead of only proposing changes: it can view them, create new ones and edit existing ones. The files need not be programs, because the tool covers source code and other text documents alike, and these proposals are stored as plain text.

The developer adds an entry with `"type": "text_editor_20250728"` and `"name": "str_replace_based_edit_tool"` to `tools` in a Messages API request. Claude then sends commands named `view`, `str_replace`, `create` and `insert`. The tool is client-side, so the drafting platform's own code carries out each command on the proposal files and returns the results.